The Databricks Genie connector divides the work of answering a data question between Claude and Genie. Claude's part is to send the question in natural language. Genie then searches the enterprise's data, both structured and unstructured, and writes the SQL. What comes back is an answer grounded in the Genie ontology, carrying deep links that lead to the Databricks sources it cites.